Idle child threads in a Claude Managed Agents multiagent session (beta) occupy a slot just as working ones do. A child thread is the isolated event stream in which a subagent runs, and threads are persistent: the coordinator agent can send a follow-up later and the subagent still has its earlier turns. A session holds at most 25 of them, whether busy or idle. When a long session has to spawn more subagents than that, archive the threads whose work is finished.